`FoundryBackend.fromEnv()` and `FoundryBackend.builder()` are the two ways to create the Microsoft Foundry backend of the Anthropic Java SDK. A backend is the platform-specific implementation that the client uses for a cloud platform, and this one is shipped in `com.anthropic:anthropic-java-foundry`. Once created, it is handed to `.backend()` on the client builder so that a Java application reaches Claude on Foundry.

```java
AnthropicClient client = AnthropicOkHttpClient.builder()
    .backend(FoundryBackend.fromEnv())
    .build();
```